Add Session Resource and List Session Resources are two endpoints of the Claude API beta that share one path, `/v1/sessions/{session_id}/resources`. The HTTP method tells them apart. Add Session Resource is called with POST and adds a resource to the session named by `{session_id}`. List Session Resources is called with GET and lists the resources of that session.

```
POST /v1/sessions/{session_id}/resources
GET  /v1/sessions/{session_id}/resources
```